In beta and limited to Claude Enterprise organizations, the Claude Tag API hands the configuration and auditing of Slack channels to your own systems. The channels in question are those served by Claude Tag, where Claude works as a teammate and answers in the thread when someone mentions it. The API is aimed at setups where each new project receives its own channel and Claude needs different instructions in each one. Software applies and checks those settings, so no person has to do it by hand.